Claude for Financial Advisors, Anthropic's plugin of ready-to-run Claude Cowork workflows, holds no client data and runs no server, according to its security policy. Data flows instead through third-party connectors, which draw live data from tools that an advisor's firm already uses. The policy, SECURITY.md in the anthropics/claude-for-financial-advisors repository, refers readers to the repository's README.md for the list of those connectors.